# Code review: a Python settings table for Claude Opus 5.6

The team's own cost-planning module contains these assumptions about Claude Opus 5.6. Prices are per million tokens (MTok).

```python
CACHE_READ_SHARE = 0.10   # applied to every model
CACHE_WRITE_PRICE = 5.00  # any cache duration
DEFAULT_EFFORT = "high"   # applied to every model
THINKING_MODE = "budget_tokens"
```

**Cache reads.** No single share of base input price covers all models. It is 5% for Claude Opus 5.6, Opus 5.5, Sonnet 5.6 and Sonnet 5.5; 2.5% for Claude Fable 5.2, Mythos 5.2, Fable 5.1 and Mythos 5.1; and 10% for the rest. The submitted constant doubles the Opus 5.6 read price, which is $0.20 / MTok.

**Cache writes.** Opus 5.6 has two prices: $5 / MTok for a 5-minute write and $8 / MTok for a 1-hour write.

**Effort.** The effort parameter steers how deeply a model thinks. Its Claude API default is `high` on Claude Fable 5.2, but `medium` on Claude Opus 5.6, Claude Sonnet 5.6 and Claude Haiku 5.5.

**Thinking.** `budget_tokens` belongs to extended thinking, the manual mode on earlier models. Opus 5.6 uses adaptive thinking, where the model decides how much to think, and it is always on. The same holds for Fable 5.2 and Sonnet 5.6, while Haiku 5.5 is adaptive without the "always on" label.

The revision stores values per model:

```python
ASSUMPTIONS = {
    "claude-opus-5-6": {
        "cache_read_price": 0.20,
        "cache_write_5m_price": 5.00,
        "cache_write_1h_price": 8.00,
        "default_effort": "medium",
        "thinking_mode": "adaptive, always on",
    },
}
```

These keys are the module's own labels, not API request fields.